**Q: I've listed an MCP server on my Claude Managed Agents agent in Go. How do I actually hand its tools to the agent?**

Add an MCP toolset entry to the agent's `Tools` list. Each entry is an `anthropic.BetaAgentNewParamsToolUnion`, and the `OfMCPToolset` variant exposes the tools of a declared MCP (Model Context Protocol) server. Both fields below belong to `anthropic.BetaAgentNewParams`, passed to the beta call `client.Beta.Agents.New`:

```go
MCPServers: []anthropic.BetaManagedAgentsURLMCPServerParams{{
    Name: "github",
    URL:  "https://api.githubcopilot.com/mcp/",
}},
Tools: []anthropic.BetaAgentNewParamsToolUnion{
    {
        OfMCPToolset: &anthropic.BetaManagedAgentsMCPToolsetParams{
            MCPServerName: "github",
        },
    },
},
```

The toolset points to the server by name, so `MCPServerName` should repeat the `Name` you gave in `MCPServers`. Here both are `"github"`.